**A blank where the label should be**

An IT analyst named Renee builds a spreadsheet of files attached to Claude chats. Many rows show nothing in her label column, and her script fills those cells with "unlabeled." A coworker insists that several of those documents did carry labels.

Renee's data comes from the Claude Compliance API's Get chat messages endpoint, `GET /v1/compliance/apps/chats/{claude_chat_id}/messages`. There, an uploaded file's `purview_sensitivity_labels` field reports the Microsoft Purview sensitivity labels the file had at upload. A null in this field means that no answer is available. One cause is that Anthropic had not enabled the field for the organization when the file was uploaded. The field is also always null for a project file.

Her fix is to write "unknown" for null. Only type `found` with an empty `labels` means that the file had no label.